Consider a workload of 10 million input tokens and 2 million output tokens on `claude-mythos-5-1`. At base rates of $10 and $50 per million, it costs $100 plus $100, or $200. The same volume can be processed for $100, because one request path halves both the input and the output price. Verified organizations using Claude Mythos 5.1 get that 50% discount by submitting the work through the Batch API.